`name` is a body parameter of the Claude API's `POST /v1/user_profiles` endpoint, and it is optional for all profiles. It holds the real-world name of the company or individual that the profile represents, with a maximum of 255 characters. On a profile whose `access_type` is `passthrough`, it is the name of the company to which the platform resells Claude access, where that name is known.

```json
{ "access_type": "passthrough", "name": "Example Logistics Ltd" }
```